**Task-tracking tools as defaults**

TaskCreate, TaskGet, TaskUpdate, TaskList and TodoWrite are the task-tracking tools. Version 0.3.268 of the TypeScript Claude Agent SDK changed them to be default tools only on Claude 3.x, Opus 4.0–4.7, Sonnet 4.0–4.6 and Haiku 4.5. A session on any other model has to list them in `tools` or `allowedTools`, for example:

```ts
allowedTools: ['TaskCreate', 'TaskGet', 'TaskUpdate', 'TaskList', 'TodoWrite']
```